**We have a Node project, a Python script and a tool written in a third language. Can the Apify plugin turn all of them into Actors?**

The `apify-actorization` skill in the Apify plugin for Claude is meant for this. It converts existing projects into Apify Actors, which are serverless cloud programs, and the method depends on the language. JavaScript and TypeScript projects go through the SDK with `Actor.init/exit`. Python projects use an async context manager. A project in any language can be converted with a CLI wrapper. For your three, that means the SDK route for the Node project, the async context manager for the Python script, and the CLI wrapper for the third tool.